Replacing the CA, or certificate authority, is a step that you must carry out in time on an MCP tunnel in Claude Enterprise, ahead of the CA's expiry. The duty is identical under all three certificate options: setup token, your own CA, and your own server certificate. It holds even with a setup token, where the tunnel stack's setup component is what created and added the CA.